Fast mode in Claude Code, the high-speed configuration with a higher cost per token, follows your model switches. Moving to most unsupported models, such as Opus 4.7, turns it off. After that, it comes back on a supported Opus model when your saved preference is on. Per-session opt-in, which resets fast mode each session, changes the return step: with it set, you run `/fast` to turn fast mode on again.